The Benevity plugin for Claude searches Benevity's database of nonprofits. According to the plugin's listing on the Claude marketplace, that database holds more than 2.3 million verified nonprofits. The listing states the figure in its description of the plugin: "Search for trusted causes to donate to or volunteer with from Benevity's database of more than 2.3 million verified nonprofits."